**Should the runner reach the Anthropic API directly?**

The expected result for the Anthropic API depends on how your self-hosted Claude Code runners are set up. Without direct API access, a connection to the API's address on port 443 must fail, and the test prints `PASS Anthropic API is blocked`. Where you did open direct access, a call to `https://api.anthropic.com/v1/models` at that address must return 401, giving `PASS Anthropic API answers 401`. In `egress-check.sh`, the egress check script for the self-hosted Agent Proxy (public beta), the address is `API_IP` and the switch is `DIRECT_API_OPEN`: `no` for the first case, `yes` solely for the second.